A developer running Claude Opus 5.5 at its default `medium` effort on repository tasks may ask what a costlier two-model setup adds. On Anthropic's internal agentic-coding benchmark, the default run alone solved 86.6% of attempts for $0.84 USD each. A setup costing $2.92 USD per attempt reached 90.1%, which is 3.5 points more for about 3.5 times the money. That setup changed two things: it raised the Claude Opus 5.5 executor to `high` effort, and it added Claude Fable 5.1 as an advisor for the executor to consult.